The content-gate-popups skill is part of the Email List Growth - Automations.app plugin in the Claude marketplace. It plans and sets up content gate popups and content lockers that capture email addresses for a resource, a video or a bonus page. Part of its job is deciding which material stays public and which unlocks only after a visitor submits the form.